`auto` is the default value of the global `--format` flag in the Anthropic CLI (`ant`), and it yields indented JSON. The flag also accepts `json`, `jsonl`, `yaml`, `pretty`, `raw` and `explore`, the last being an interactive TUI (terminal user interface). One exception applies when the flag is omitted at a terminal: list and retrieve commands open `explore`, as does `stream` before `ant` 2.17.0.

```sh
ant beta:agents retrieve --agent-id agent_01... --format yaml
```